A media archivist at a training company is tired of downloading each session by hand and wants the files to end up in the company's own cloud storage.

Four recording guides appear in the use-case index of the `zoom-general` skill, part of the partner-built Zoom plugin for Claude in anthropics/knowledge-work-plugins. For sessions built on the Video SDK, "Video SDK Bring Your Own Storage" configures cloud recordings to write directly to your own S3 bucket. "Recording Download Pipeline" automates recording retrieval and storage pipelines, replacing the archivist's manual step. "Raw Recording" captures raw streams for custom recording and processing pipelines. "Recording & Transcription" manages post-meeting recordings and transcript workflows.

The first two paths are `use-cases/video-sdk-bring-your-own-storage.md` and `use-cases/recording-download-pipeline.md`; which one applies depends on whether the archivist wants Video SDK recordings written straight to the bucket or recordings fetched afterward.